**Short version please: is Claude Fable 5 to Claude Fable 5.2 just a string swap?**

The swap is the first step:

```python
model = "claude-fable-5"  # Before
model = "claude-fable-5-2"  # After
```

A lot carries over untouched: the API surface, tokenizer, context window, output limits, and always-on adaptive thinking. Several changes can still break working code, including these four:

- Forced tool choice (`tool_choice` of type `any` or `tool`) returns a 400 error.
- Editing `system`, `tools`, or earlier messages invalidates thinking blocks, and sending them back returns a 400 error.
- Claude Fable 5 can't read thinking blocks from Claude Fable 5.2, so the API drops them if a conversation moves back.
- The `computer_20251124` tool type returns a 400 error everywhere except Amazon Bedrock.

Check your code against each one before moving traffic.